A cleanup script at an animation studio is supposed to remove an abandoned collection of Claude add-ons and attach a replacement Git repository. Its author has searched for calls that delete or connect a collection and found none.

Those steps happen in claude.ai. Plugin marketplaces are created, connected to repositories and deleted there, not through the Plugins API. The API, which serves Claude Enterprise organizations only, handles the surrounding work:

```http
GET  /v1/organizations/plugin_marketplaces
GET  /v1/organizations/plugin_marketplaces/{marketplace_id}
POST /v1/organizations/plugin_marketplaces/validate_repository
POST /v1/organizations/plugin_marketplaces/validate_archive
```

The first call finds a marketplace's ID, and the second looks that marketplace up. The two validation calls check marketplace content before it is connected. The script can identify the old marketplace and validate the replacement repository using an Enterprise Admin API key, then hand the deletion and the connection to someone working in claude.ai.